An admin preparing to offer Enterprise Frontier Safeguards (EFS) on Claude Platform should slow down at three moments. One is selecting **Customer use**, which leaves no self-service way back. Another is linking the internal organization, a permanent connection. The third is stating that an organization handles no protected health information (PHI), after which HIPAA readiness is closed to it. All three happen during step 1, accepting the EFS terms, in the Verification Portal at portal.anthropic.com.